`get_mongo_client(mongo_uri)` opens the MongoDB connection in the March 2024 Claude Cookbook RAG tutorial for Claude and MongoDB. The Python function returns a `pymongo.MongoClient` built from the cluster URI. If `pymongo.errors.ConnectionFailure` is raised, it prints the error and returns `None`. The notebook then selects the `tech_news` database and `hacker_noon_tech_news` collection from the client.

```python
def get_mongo_client(mongo_uri):
    try:
        client = pymongo.MongoClient(mongo_uri)
        print("Connection to MongoDB successful")
        return client
    except pymongo.errors.ConnectionFailure as e:
        print(f"Connection failed: {e}")
        return None

mongo_client = get_mongo_client(mongo_uri)
db = mongo_client["tech_news"]
collection = db["hacker_noon_tech_news"]
```